**Java dev here. In which setups does the environment leave the Managed Agents web tools unfiltered, and what's my knob if it does?**

Two cases in Claude Managed Agents (beta): cloud environments with `unrestricted` networking, and self-hosted environments. Neither limits `web_search` or `web_fetch`. Only `limited` networking applies its `allowed_hosts` list to those tools.

The knob sits on the agent side. Set `allowed_domains` or `blocked_domains` on the tool's entry in the agent toolset to restrict it further. In Java these are spelled `allowedDomains` and `blockedDomains`, and PHP uses the same names. The C# and Go SDKs capitalize them as `AllowedDomains` and `BlockedDomains`.